**The Accessibility API and Quartz as a route to the Mac desktop**

Two native macOS mechanisms, the Accessibility API and the Quartz event system, give an AI agent a way to work with a Mac's applications, its windows and the UI elements on screen. These are the mechanisms used by MacOS-MCP, the MCP server for macOS desktop interaction in the Claude marketplace, whose listing calls the capability native macOS integration.